# Troubleshooting: Claude Desktop on 3P applies no settings after a Linux managed file is added

**Symptom.** After `/etc/claude-desktop/managed-settings.json` was placed on a Linux device, Claude Desktop on third-party (3P) uses neither the managed settings nor the user's local ones.

**Likely cause.** The file failed the ownership and permission checks. A rejected file contributes no settings, yet the device still counts as managed, so local settings are switched off as well. That state lasts until the file is fixed and the app is relaunched.

**Find the reason.** The app records it in `main.log`. Look in `~/.config/Claude/logs/`, or in `~/.config/Claude-3p/logs/` once the app is running in 3P mode:

```bash
grep managed-settings.json ~/.config/Claude/logs/main.log ~/.config/Claude-3p/logs/main.log
```

**Check each condition.** They ensure that the configured user cannot edit the file.

| Requirement | `managed-settings.json` | `/etc/claude-desktop` |
| - | - | - |
| Kind | Regular file, not a symlink | Directory, not a symlink |
| Owner | root | root |
| Group- or world-writable | Not allowed | Not allowed |
| Readable by configured users | Required | No stated requirement |

**If permissions are correct, inspect the contents.** The same log names any key that fails schema validation. In a hand-written file, keys sit at the top level, spelled exactly as in the configuration reference, without a wrapper object and without nesting:

```json
{
  "inferenceProvider": "gateway",
  "inferenceGatewayBaseUrl": "https://gateway.example.com",
  "inferenceGatewayApiKey": "sk-example",
  "inferenceCustomHeaders": { "X-Tenant-Id": "acme" }
}
```

Relaunch the app after making the correction.